`CwdChanged` is the Claude Code hook event that fires when the working directory changes, for example when Claude executes a `cd` command. It is useful for reactive environment management with tools like direnv. A hook on this event is a user-defined shell command, HTTP endpoint, MCP tool call, LLM prompt or subagent that Claude Code executes automatically.